An editor at a guidebook publisher has years of articles about hotels, trails, and neighborhoods, yet a custom trip plan still takes her staff days to assemble by hand. She wants to know whether anyone has turned such an archive into plans more cheaply.

Chris Whyde, a Senior VP of Engineering and Data Science, is quoted among the Claude on Amazon Bedrock customers on Anthropic's Claude on AWS page; Bedrock is the route where AWS fully manages Claude models. He said that by extracting geospatial data (information about locations) from his company's vast content libraries, Claude rapidly built personalized travel itineraries that would otherwise take his team days to craft manually. According to Whyde, this had already reduced production costs by 80% in tested markets. The figure is his, and it applies to those tested markets.